**Code review: the table that compares traditional tool calling with PTC**

This review covers the Python and pandas code that compares two agents in the Claude Cookbook tutorial on Programmatic Tool Calling (PTC), published November 24, 2025. PTC is the Claude API capability that lets Claude call tools from code it writes in the code execution environment. Both agents used claude-sonnet-4-6 on the same team expense question.

```python
import pandas as pd

comparison_data = {
    "Metric": [
        "API Calls",
        "Total Tokens",
        "Elapsed Time (s)",
        "Token Reduction",
        "Time Reduction",
    ],
    "Traditional": [
        api_count_without_ptc,
        f"{total_tokens:,}",
        f"{elapsed_time:.2f}",
        "-",
        "-",
    ],
    "PTC": [
        api_count_with_ptc,
        f"{total_tokens_ptc:,}",
        f"{elapsed_time_ptc:.2f}",
        f"{((total_tokens - total_tokens_ptc) / total_tokens * 100):.1f}%",
        f"{((elapsed_time - elapsed_time_ptc) / elapsed_time * 100):.1f}%",
    ],
}
df = pd.DataFrame(comparison_data)
print(df.to_string(index=False))
```

**Metrics.** Three raw measurements are recorded per approach: API calls, total tokens and elapsed seconds. Keeping all three is worthwhile, because they did not move together.

**Denominators.** Each reduction divides the difference by the traditional figure (`total_tokens` or `elapsed_time`), so the percentage is the share of the baseline that PTC removed. The traditional column holds a dash in those two rows, since it is the baseline.

**Token row.** The printed table listed 110,473 tokens for traditional tool calling and 15,919 for PTC. The formula turns that pair into 85.6%.

**Time and call rows.** The runs took 35.38 and 34.88 seconds, which the second formula reports as 1.4%. The table showed 4 API calls in both columns.

**Requested wording for any summary of this table.** The result should be described as a token saving. In this run, PTC cut tokens sharply while the duration barely changed and the call count stayed level.